**Anthropic's Data Processing Addendum and the Commercial Terms of Service**

Anthropic's Data Processing Addendum (DPA) is automatically incorporated into Anthropic's Commercial Terms of Service. The addendum comes with Standard Contractual Clauses (SCCs), so those clauses enter the Commercial Terms along with it. This arrangement concerns Anthropic's commercial products, for example Claude for Work and the Claude API. It has one exception: when Claude is reached through a third-party platform or service provider, that platform's terms of service govern the use.